**Before I reply to the customer about `access_denied`**

*Ticket open: customer's link attempt ended in `access_denied`. What do I check, and what do I ask them?*

Look at your own app before writing back, because two causes in Claude Platform OAuth linked billing (beta) are yours to fix: the **Who can link** setting, and the **Test users** list of an app that isn't live. If both are in order:

1. Tell the person that linking didn't complete, without assuming they declined.
2. Ask which Claude account they signed in with, and what role they have in the organization they want to link.
3. Send them to approve again with a new pushed authorization request.